**Q: Starter guardrails for Claude Code on Google Cloud? No usage data yet.**

Three examples of reasonable defaults appear in the claude.com article "Manage costs and demonstrate ROI for Claude Code on Google Cloud" (October 27, 2026): an org-wide spend cap, a default model, and a model allowlist. The spend cap is a limit for the organization as a whole, and the allowlist is the set of models that developers are permitted to use. Model settings matter for cost because each model has its own price per token. The article offers these three as examples of where to begin. Once usage data arrives, it advises refining them by role and team.